A pension fund's chief operating officer hears colleagues complain that analysis and routine operations eat their week. She wonders whether any investment manager has reported real time savings from AI, and how those savings were counted.

Norges Bank Investment Management (NBIM) is one reported case. According to Anthropic's article "Building AI agents for financial services", dated October 30, 2025, NBIM employees saved hundreds of cumulative hours per week on analytical and operational tasks using Claude. The word "cumulative" matters for her comparison: the hours are added up across employees each week and are not a per-person figure. If she brings the example to her board, the accurate form names NBIM, the two kinds of task, the weekly cumulative measure, and Anthropic as the party that reported it.